A PTC script, meaning the code that Claude writes under programmatic tool calling on the Claude API, is not limited to one kind of tool. It can invoke client-side tools, which the developer's harness executes, and server-side tools, which run on Anthropic infrastructure. At every such call the code execution container pauses, the tool is executed, and the result passes back to the running code. The individual results never enter Claude's context; Claude receives the script's final output and nothing else from the run.